A cell leader's lathe seized last week. It has been looked at and written up, yet it still heads the morning page as a machine to lock out, and he wants to know what clears it.

The write-up does not. In the morning-plant-pulse skill of Anthropic's Claude for Manufacturing plugin, a diagnosis never takes a machine off the lockout list. A machine comes off once it reports good output two or more days later. A machine with no output rows comes off after 7 days, or after 30 while another record shows it down, unless the stop or order is still open.

One condition holds it in place: an open repair order or open stop that says "seized" in the newest export keeps the machine on. He should check whether such a record is still open for his lathe.